A practice manager at a mid-sized law firm has been asked by the partners to come to the next meeting with a view on bringing an AI model into the firm. She needs three things before she can say anything useful: an explanation of the products on offer, evidence of how other legal organizations have used them, and some idea of how an introduction would work in practice.

Anthropic's guide "Claude for the legal industry" covers those three needs. It walks through each product, offers customer examples from across the legal industry, and shares tips on how to roll out Claude inside an organization. She can use the product walkthrough to explain the options, the customer examples to show what others have done, and the rollout tips to draft a plan. The guide is listed as a 32-minute read at https://claude.com/resources/guides/claude-for-the-legal-industry.